**Custom tool results can come from a script**

The result of a custom tool can't be trusted as evidence of approval in Claude Managed Agents with async tools (beta, header `managed-agents-2026-04-01`). A script, which is how the agent calls tools in these sessions, can send that result on its own. In any environment, all it needs is a call able to use a credential the API accepts for `user.custom_tool_result`. In a self-hosted sandbox, any code with use of the worker's credential can send one too.